**One of our keener colleagues loves building skills in Claude, which is great, but I'd like someone to look at them before the whole organization gets them. Possible?**

It is, through the Publishing setting. On a Claude Team or Enterprise plan, go to Organization settings > Plugins & skills and check that Publishing is set to Requires review. With that value in place, an Owner approves a skill before everyone in the organization receives it. Anthropic lists this check among the handful of settings a nonprofit should confirm when rolling out its AI use policy. You need the Owner or Primary Owner role to change it, since Admins can invite and remove people but can't alter these settings.